Thinking blocks generated by Claude Sonnet 5.5 carried two kinds of binding when the model launched on September 28, 2026. First, they were tied to the model and to the conversation. Second, they worked only in the account that produced them or in an account linked to that one. Blocks produced by earlier models were not subject to the account restriction.